**Turning a launch command into an MCP connection (TypeScript)**

A Model Context Protocol (MCP) client that starts its own server has to separate the launch command from its arguments. The TypeScript client in MCP's "Build an MCP client" tutorial (TypeScript MCP SDK 2.0.0 or higher) receives both in one string array. Element zero becomes `command`, everything after it becomes `args`, and the resulting transport is handed to the SDK `Client` stored in `this.mcp`:

```typescript
this.transport = new StdioClientTransport({
  command: serverCommand[0],
  args: serverCommand.slice(1),
});
await this.mcp.connect(this.transport);
```

These lines open `connectToServer(serverCommand: string[])`, a method of the `MCPClient` class.